A correct deployment can still fail testing. You may have created the Amazon S3 bucket and IAM roles for Enterprise Frontier Safeguards (in beta) with the Claude Console dialog's file, run its command unedited, and still see multiple failed checks headed by "Anthropic could not assume the verify role". Editing the CloudFormation template or Terraform file is unnecessary if the refusal comes from a policy, because all of those failures can trace back to one rule. Check whether an AWS organization policy blocks Anthropic.